A developer at a freight logistics company encrypts retained Claude data with the company's own cloud key. To count how often someone at Anthropic read a shipment summary, she wrote a script that tallies decryption entries in CloudTrail and treats each as one read.

The tally cannot serve as that count. With customer-managed encryption keys (CMEK), the cloud key management service (KMS) audit log records Anthropic's use of the key. That holds for CloudTrail, Cloud Audit Logs and Azure Monitor. Keys are cached for short periods during operation, however, so an individual human read does not necessarily produce its own KMS decryption entry.

For per-read information she needs Access Transparency, which writes an `anthropic_access` event to the Compliance API Activity Feed for each human view of covered content by Anthropic personnel. Her script should count those events instead.